Overall, 14% of surveyed organizations said they did not use AI agents of any kind, for coding or anything else. Non-use fell as company size rose, from 27% of startups and SMBs to 15% of mid-market companies and 9% of enterprises. Use of coding agents across the SDLC, the software development lifecycle, climbed in the other direction: 73%, 86% and 91% for the same three groups. Both rows belong to the coding survey table in Anthropic's 2026 State of AI Agents Report.